The fourth stage of the measured search, which compares latency changes to a Claude API workload on an eval, introduces combinations. A combination is a set of changes switched on together. Before any are tried, every change other than caching, model, effort and thinking is measured once by itself. The combinations are then tested on the best configurations, where a configuration is one pairing of model, effort level and thinking setting from the earlier sweep.